A startup's head of engineering is deciding whether to adopt a new infrastructure tool. Before the team commits, he asks how mature it is, which terms govern it, and whether the files they write today will keep working.

The tool is the Anthropic Terraform provider, and it is in public beta. Its README calls it beta pre-release software. It is provided under the user's agreement with Anthropic, such as the Commercial Terms of Service, and under the Beta Services section of the Service Specific Terms.

On stability, the README warns: "As we continue development, there may be breaking changes that require updates to your configuration." His team may therefore need to edit its Terraform files as the provider develops. Anthropic invites suggestions, bug reports, feature requests and general thoughts through issues filed in the GitHub repository anthropics/terraform-provider-anthropic.